A follow-up review needs a way to point back at the review before it. The Claude Cookbook's scheduled repository reviewer (Python Claude Agent SDK, published August 26, 2026) gives the second run a string holding the earlier review's id, a string array of the earlier finding ids, and a string array of ids that no longer apply. Those fields, `previous_review_id`, `previous_finding_ids` and `resolved`, are merged into the baseline schema and marked required, producing `FOLLOW_UP_REVIEW_SCHEMA`.

```python
FINDING_SCHEMA = {
    "type": "object",
    "properties": {
        "id": {"type": "string"},
        "file": {"type": "string"},
        "summary": {"type": "string"},
    },
    "required": ["id", "file", "summary"],
}
FIRST_REVIEW_SCHEMA = {
    "type": "object",
    "properties": {
        "review_id": {"type": "string"},
        "verdict": {"type": "string", "enum": ["ok", "concerns"]},
        "findings": {"type": "array", "items": FINDING_SCHEMA},
    },
    "required": ["review_id", "verdict", "findings"],
}
CONTINUITY_PROPERTIES = {
    "previous_review_id": {"type": "string"},
    "previous_finding_ids": {"type": "array", "items": {"type": "string"}},
    "resolved": {"type": "array", "items": {"type": "string"}},
}
FOLLOW_UP_REVIEW_SCHEMA = FIRST_REVIEW_SCHEMA | {
    "properties": FIRST_REVIEW_SCHEMA["properties"] | CONTINUITY_PROPERTIES,
    "required": [*FIRST_REVIEW_SCHEMA["required"], *CONTINUITY_PROPERTIES.keys()],
}
```